Friends keep asking a landscape designer why her Mac answers their texts with a strange code. She changed a setting weeks ago while experimenting and forgot about it.

Her iMessage plugin for Claude Code (`imessage@claude-plugins-official`) is on the `pairing` policy. When she runs `/imessage:configure`, the skill tells Claude to flag this immediately, without waiting to be asked. The scripted wording is: "Your policy is `pairing`, which auto-replies a code to every contact who texts this Mac. Switch back to `allowlist`?" The skill also tells Claude to offer the command that makes the switch:

```
/imessage:access policy allowlist
```

Under `allowlist`, only the senders she has listed reach the assistant, and texting herself keeps working. The plugin's README says other senders are dropped silently, with no auto-reply.